# Two Claude Code terminal behaviors that depend on your version

### v2.1.208: large tables

Up to this version, Claude Code rendered a Markdown table in full, however many rows it had. A session containing a very large table could therefore stall on resume while the table was drawn again.

Since then, a table longer than 200 rows is shown as its first 200 rows plus a `… N more rows not shown` line. The cap affects the display alone. Every row remains in the conversation, and the `/copy` command picks up the complete table. Asking Claude to write the table to a file suits cases where it is too large for the terminal.

### v2.1.301: stray characters on old VTE terminals

Terminals built on a VTE library older than 0.53 may print `>0q` when Claude Code starts or `>4m` once it exits. Both fragments are the tail ends of control sequences that Claude Code sends. From v2.1.301 onward, Claude Code skips the two sequences when it identifies such a terminal, so updating is the first fix.

The skip relies on that identification. Should the fragments survive the update, check the library version from the terminal's shell:

```bash
echo $VTE_VERSION
```

On a VTE-based terminal, any value under `5300` indicates a library older than 0.53. Update the terminal or replace it with one that has VTE 0.53 or later. In any other case, use the general help routes, such as a `/doctor` setup checkup inside Claude Code.